**I only have time to write example arguments for a few of our tools. How do I pick which ones?**

Look for three traits in each tool's `input_schema`: nested objects, optional parameters, and inputs that are sensitive to format. Complex tools like these gain the most from the Claude API's `input_examples` field, an optional array of sample input objects on a tool definition. Concrete, valid inputs show Claude how to use such a tool more effectively.

A `get_stock_price` tool with one required `ticker` string has no nesting and nothing optional, so it can wait behind a tool whose arguments contain objects inside objects. Keep two limits in mind. Clear descriptions are still the most important factor in tool performance, so fix those first. Each example also has to be valid against the tool's schema.